**`messages` retention rules for async tool calls**

`messages` is where the Claude Messages API reads an async call's state, since it reads that state only from the conversation. What has to stay depends on the call's phase:

- **Running:** keep the call and every result sent for it so far.
- **Ended:** keep the call and its first result for as long as `messages` still contain any later result of that call.

An async call is one whose first `tool_result` had `status: "running"`.